**Q: I thought the Vertex client was the only way to reach Claude on Google Cloud from PHP. Our setup is the Anthropic managed one. Do I still use it?**

No. The Anthropic PHP SDK supports Claude Models on Google Cloud (Anthropic managed) through a separate class, `Anthropic\GoogleCloud\Client`, which is in beta. `Anthropic\Vertex\Client` is for the Google managed offering.

You give the Anthropic managed client its workspace through the `workspaceId` constructor argument:

```php
// $workspaceId holds your workspace ID
$client = new \Anthropic\GoogleCloud\Client(workspaceId: $workspaceId);
```

As an alternative, set the `ANTHROPIC_GOOGLE_CLOUD_WORKSPACE_ID` environment variable. This client also requires the `google/auth` package as a soft dependency, so add that package to your project alongside `anthropic-ai/sdk`.